**Q: I remember Claude Code replacing how it tracks tasks at some point. When did that happen, and was there any way to stay on the earlier approach?**

The change came in Claude Code 2.1.16, which added a new task management system with new capabilities such as dependency tracking. A way to hold off arrived in version 2.1.19. That release added the environment variable `CLAUDE_CODE_ENABLE_TASKS`, and setting it to `false` kept the old system:

```bash
CLAUDE_CODE_ENABLE_TASKS=false
```

The Claude Code changelog described this switch as a way to keep the old system "temporarily", so it was offered as a stopgap and not as a permanent alternative to the 2.1.16 task system.